**Reusing one bucket for both settings**

A two-person team building a garden-planning assistant on Claude Platform already made one bucket for the encrypted data that Anthropic writes. Now they want readable conversation copies as well, and they would rather not build a second bucket.

Enterprise Frontier Safeguards (EFS, in beta) lets them reuse it. On Claude Platform, the bucket under **Sealed Safety Data storage** can also be selected for **Safety Case and Transcript storage**, which sets where Transcripts (readable prompts and responses) and Safety Cases go. The choice is available at the first save or at a later time, so having skipped it earlier doesn't lock them out.

The condition varies by bucket type. An Amazon S3 bucket must be one that can receive Transcripts and Safety Cases. With Google Cloud Storage, the Data retention page must show the **Safety Case and Transcript storage** setting.